# Worked example: reading a cell map in Claude Science

A researcher has added Claude Science in Claude and opens a chat on her computer. She attaches an `.h5ad` file of single-cell data and writes, "Which cell types does this data hold?"

**The map.** Along with its answer, Claude sends a cell map, which she selects to open beside the chat. Each dot is a single cell, and the colors and labels show cell types. Tabs above the map let her recolor the dots, for example by gene or by sample.

**One cell type.** She selects the name of a cell type. The viewer shows the number of cells of that type and the genes that mark it.

**One gene.** To see where a particular gene is active, she selects **Gene** and searches for it. Her second search finds nothing because that gene is not in the map, so she asks Claude to add it.

**One patch of cells.** A small group at the edge of the map looks interesting. She clicks **Select**, draws around those cells, and clicks **Ask Claude** to ask about that group specifically.

**Saving.** The map has two download icons with different results. The icon inside the viewer saves the current view as a PNG image. The icon at the top of the panel saves the data file. She wants a picture for her slides, so she uses the one inside the viewer.

Before sharing anything with a colleague, she checks what the files contain. They include her sample names and gene levels, which is why they should be reviewed before sharing either the chat or a single result.